**Code review: a Python export of the Analytics cost report**

This script calls the Claude API's beta Get Cost By Dimension endpoint over plain HTTP. It needs a key with the `read:analytics` scope or an Admin API key; organizations with HIPAA readiness enabled get a 400 error.

```python
import os
import requests

URL = "https://api.anthropic.com/v1/organizations/analytics/cost"
headers = {
    "anthropic-version": "2026-10-21",
    "anthropic-beta": "analytics-usage-cost-2026-08-24",
    "Authorization": f"Bearer {os.environ['ANTHROPIC_API_KEY']}",
}
params = {"starting_at": "2026-09-01T09:45:00Z", "group_by[]": "model"}

body = requests.get(URL, headers=headers, params=params).json()
rows = body["data"]
period_start = params["starting_at"]
```

**Comment 1: only one page is read.** When `has_more` is true, send `next_page` as the `page` parameter and leave the other parameters unchanged:

```python
while body["has_more"]:
    body = requests.get(
        URL, headers=headers, params={**params, "page": body["next_page"]}
    ).json()
    rows.extend(body["data"])
```

Also check the status code. A cursor can expire after the data refreshes, which yields HTTP 410 and means restarting from the first page.

**Comment 2: `period_start` is wrong.** With no `time_bucket_width`, each row's `starting_at` is the requested value rounded down to the hour, so these rows begin at 09:00 UTC and not 09:45. When a bucket width is set, it is the start of that row's bucket. Read the inclusive RFC 3339 UTC timestamp from the row.

**Comment 3: freshness is ignored.** `data_refreshed_at` identifies the export that served the response, and anything later is incomplete. Pin `ending_at` to it or earlier for stable results. Handle null as well, which comes with empty `data` when no export covers any part of the range.

**Comment 4: don't mark the export final yet.** Data typically refreshes every 4 hours, and revisions continue until about 7 days after the usage's calendar month ends. October 1 values, for example, can change until about November 7.